**Every GET route works for the Viewer role, doesn't it? Then why does `/work/stats` succeed while `/work/poll` returns 403 on Claude Models on Google Cloud (Anthropic managed)?**

Access depends on the permission assigned to a route, not on its HTTP method. `roles/claude.viewer` holds the `get` and `list` permissions on workspace resources, and `environments.get` authorizes these reads:

```
GET /v1/environments/{environment_id}
GET /v1/environments/{environment_id}/work
GET /v1/environments/{environment_id}/work/stats
GET /v1/environments/{environment_id}/work/{work_id}
```

`GET /v1/environments/{environment_id}/work/poll` uses GET as well, but polling is a self-hosted sandbox worker action, so Google Cloud IAM checks `environments.processWork` there. Only `roles/claude.user` and `roles/claude.admin` include it. To inspect the environment, its queue, the queue's statistics or a single work item, stay with Viewer and the four routes above.